Rate limits and the monthly spend cap rise as a pair on Claude Platform on AWS, because both belong to a fixed step called a usage tier. An organization that wants to climb can ask for a higher tier instead of waiting. It can also be moved up automatically once a history of paid AWS Marketplace invoices accumulates. Newly created organizations are all placed on the same tier, which is named Start.